Hana teaches an evening course on infrastructure as code. For next week's exercise, students will inspect an agent and tick off a checklist of its individual tools, and she wants the checklist to be complete.

Her reference is `anthropic_beta_bedrock_agent`, a data source of the public-beta Anthropic Terraform provider that retrieves a Managed Agents agent on Amazon Bedrock by its required `agent_id`. The read-only list `tools.agent_toolset_20260401.configs` holds per-tool configurations and covers eight agent tools: `bash`, `edit`, `glob`, `grep`, `read`, `web_fetch`, `web_search` and `write`. Her checklist therefore needs eight rows, spelled exactly that way, with underscores in the two web tools. She also reminds students that `custom`, `mcp_toolset` and `memory_toolset_20261030` are separate nested attributes of `tools`, so they do not count among the eight.